Halfway through a long answer, with one tool call already complete, Claude Code stops receiving data on Mei's laptop. Mei maintains an open-source library, and she worries that the finished part will be thrown away when the connection is cut.

Claude Code preserves it. This case covers an abort of a stalled connection that happens after Claude has completed a block of text or a tool call, or has started one after finishing its thinking, but before the response is finished. Claude Code keeps what Claude completed, carries the turn on from any tool calls Claude finished, and displays the notice `The response above may be incomplete`. Mei should read the output with that notice in mind.

Two situations can differ: in a non-interactive session, and for a subagent's response in any session, Claude Code may first prompt Claude to continue the response.